**Q: Who is Claude via AWS AI Factories actually meant for?**

A: Anthropic says it is built for regulated and sovereign workloads. Claude via AWS AI Factories runs Claude in a customer's own data center on a dedicated deployment that AWS builds and operates, and Anthropic describes a few kinds of customers who want that arrangement. Some need dedicated compute. Others work in a highly regulated industry, or operate under strict data sovereignty laws that require keeping data on premises. According to Anthropic, the wish to run the most capable AI models in one's own data center comes from customers across industries, for these differing reasons.